# Reference: Charts 7 to 12 in the Earnings Update Report

The earnings-analysis skill, shipped in the earnings-reviewer agent plugin of Anthropic's financial-services GitHub repository, numbers the charts in its DOCX earnings update template and assigns each to a run of pages. The last six sit with the thesis, valuation and appendix material.

**Pages 6-7, Updated Investment Thesis (embed 1-2 charts).** Chart 7 shows valuation vs. historical, and Chart 8 is an estimate revision comparison. These pages also contain the half-page Risks Update, a brief look at any newly identified risks and at whether existing risks have eased or grown worse.

**Pages 8-10, Valuation & Estimates (embed 1-2 charts).** Chart 9 plots bands for either the price-to-earnings multiple (P/E) or enterprise value to EBITDA (EV/EBITDA). Chart 10 is the price target walk, which moves from the old target to the new one.

**Pages 11-12, optional Appendix.** Chart 11 is a peer comparison, and Chart 12 is the slot for additional supporting charts. The appendix itself is conditional in parts: the written peer comparison, including market share implications, applies if peers have reported; the detailed quarterly models (income statement detail, cash flow highlights, balance sheet highlights) appear if space allows; and call transcript highlights with key Q&A excerpts and notable management quotes are optional.

**Rules that apply to every chart.** A caption reading "Figure X - [Title]" goes above, a "Source: [Source]" line goes below, and the styling is professional. Tables on the same pages have their own requirements: a source line at the bottom, clear column headers and shading on the header rows.